`budget_tokens`, the thinking budget for Claude Platform's deprecated extended thinking setting, is not enforced as a cap. Once a valid value is set, the tokens actually spent on thinking can fall short of it or go over it. The hard limit on a request is `max_tokens`. A request with a budget of 4,000, for example, may use fewer than 4,000 thinking tokens or more than 4,000.